**Does remembering things force a rewrite?**

A community garden app has an agent that should keep notes about each plot from one session to the next. Its volunteer developer runs the agent's jobs through a command-line program and fears that persistent notes mean rewriting everything in a programming language.

No rewrite is needed. In Claude Managed Agents (beta), memory stores work with both kinds of self-hosted worker, the process that claims sessions and handles their tool calls on your own infrastructure. The `ant` CLI worker supports memory stores using the default sync settings. The SDK workers, available in Python, TypeScript and Go, support them too and add configurable sync.

The volunteer can therefore stay on the `ant` CLI worker as long as the defaults are acceptable. As far as memory stores go, the reason to move to an SDK worker is wanting to change how the sync behaves.